Delete project, part of the Compliance API for Claude Enterprise organizations, handles scheduled tasks only partly when it deletes a project in the new projects experience. The call ends some of the project's scheduled tasks, while others can keep running afterward. A task that survives can be deleted in claude.ai by the user who owns it.